Linking a Visual Studio project against the Zoom Meeting SDK for Windows takes two linker settings, both made in the project properties for All Configurations on x64. The library name `sdk.lib` goes into Linker → Input → Additional Dependencies, and the folder `$(SolutionDir)SDK\x64\lib` goes into Linker → General → Additional Library Directories. The Zoom plugin in Anthropic's knowledge-work-plugins repository gives these steps as part of its fix for a missing `sdk.lib` file or the error `LNK2019: unresolved external symbol`.